# The server is up, but nothing manages the sandboxes

A 3D-printing service uses self-hosted Claude Managed Agents on Kubernetes to check model files in three environments. After upgrading the server, the operator sees that the dispatcher, the component that manages sandboxes, is still scaled to zero and considers scaling it up by hand.

Upgrading the sandbox chart is what starts the dispatcher again. Do it only after the server chart's `helm upgrade` has succeeded:

```bash
helm upgrade cma kubernetes/chart --namespace cma -f cma-values.yaml --wait
```

Run the command once per environment, so three times here, substituting each environment's Helm release name, namespace and sandbox values file.

Check the cluster first. On GKE 1.36.3-gke.1767000 or later with sandboxes on the `v1alpha1` API, separate steps for the GKE version apply in place of this command.